`AddTelemetryDestinationWorkspace` and `RemoveTelemetryDestinationWorkspace` authorize `POST` and `DELETE` on `/v1/organizations/telemetry_destinations/{id}/workspaces/{workspace_id}` in Claude Platform on AWS. They apply to the workspace in the route, and only on a destination whose **Workspaces** option is **Selected**; an **All except** list is changed with `UpdateAccountTelemetryDestination`. The list is read with `ListAccountTelemetryDestinationWorkspaces` (`GET /v1/organizations/telemetry_destinations/{id}/workspaces`). An IAM policy that denies `aws-external-anthropic:Create*`, `Update*` or `Delete*` still allows adding and removing. All three workspace-list actions are CloudTrail Management events.